**I've maintained mobile SDK integrations for years, and upgrades are where things usually bite. What's the advice on deprecations for Zoom Contact Center on Android?**

The Zoom plugin in the `partner-built` folder of the GitHub repository anthropics/knowledge-work-plugins gives two pieces of advice in its Android reference map, an index of the Zoom Contact Center Android SDK. First, review `deprecated.html` in each SDK version package, which means checking it for every version you take on. Second, in the map's words, "Keep runtime guards for enum/value additions and optional callbacks."

The enums that the map lists for this SDK are `ZoomCCIInterfaceType`, `ClientEvent`, `IMStatus`, `CCServerType` and `VideoPreviewOption`.